ZDR, short for zero data retention, applies to Claude's OpenTelemetry API tracing by inheritance: each span has the same eligibility as the feature that produces it. Tracing is eligible, with `/v1/messages` as the applicable endpoint, and restrictions apply to Covered Models. Claude Managed Agents isn't eligible for ZDR, so the spans it produces aren't eligible either.